**Questions and answers about rank fusion in a hybrid RAG retriever**

These answers describe the Python `Retriever` class from the Claude Academy course Building with the Claude API, which merges vector search and BM25 lexical search through reciprocal rank fusion (RRF). RRF gives each document the sum of `1 / (k + rank)` over all rankings, and higher totals rank first.

*What value does the constant k take?*
A common choice is 60. The course's hand-calculated example uses 1 instead, to make the results clearer.

*What does that example show?*
With k = 1, Section 2 ranks 1 in vector search and 2 in BM25, scoring 1/(1+1) + 1/(1+2) = 0.833. Section 6, ranked 3 and 1, gets 0.75. Section 7, ranked 2 and 3, gets 0.583. Doing well in both lists carries Section 2 to the top.

*What does the search method look like?*

```python
def search(self, query_text: str, k: int = 1, k_rrf: int = 60):
```

It fetches results from all indexes, tracks the rank each document holds in each index, applies the RRF formula, and returns one merged, sorted list. Note that `k` and `k_rrf` are separate parameters, with defaults of 1 and 60.

*Does fusion improve results?*
It did in the course's test. For "what happened with INC-2023-Q4-011?", vector search alone ranked financial analysis second. The hybrid retriever returned cybersecurity, software engineering and legal developments in that order, putting the more relevant software engineering chunk second.

*Is fusion limited to two indexes?*
No. Any index implementing the `SearchIndex` protocol's `add_document()` and `search()` methods, such as a keyword-based, graph-based or specialized domain index, is included in the fusion automatically once the `Retriever` wraps it.